Moving the CA (certificate authority) is needed in one case when removing a Claude Enterprise MCP tunnel install: the first Docker Compose host leaves while added hosts using its certificate stay. One added host becomes the new first host:

1. Copy everything in `data/` except `connect-token` to it from the first host, with the same owner and mode.
2. Delete any transfer copy, but keep your backup of `data/`.
3. Move the daily renewal to that host.
4. Create both containers again there.

In any other removal, skip the step.